Students should stay off real client matters with the plugin while any ethical precondition remains open at a law school clinic. An open precondition could be an unconfirmed Claude account tier, an undecided practice on disclosing AI use to clients, missing data-handling rules, or unsettled safeguards for a practice area. Claude's instruction in that case has two parts: flag it in the plugin's configuration, and record the note about student use until resolution. The rule comes from the `cold-start-interview` setup skill in Anthropic's `legal-clinic` plugin, found in the anthropics/claude-for-legal GitHub repository.